Timings marked "quality not checked" are what a Claude API project gets when it measures latency changes with no eval in place, and the changes themselves stay proposals. Caching, streaming and limits are all subject to this, since every workload differs. The way out for a project with no eval is to have one built, which is the job of this command:

```
/claude-api build-eval
```